**Q: Our finance lead asked whether the CCU totals for Claude already include tax. We use both Claude Platform on AWS and Claude in Microsoft Foundry.**

They don't include it. On both platforms, usage is metered pre-tax in Claude Consumption Units (CCUs), the invoicing unit worth $0.01 USD each. A count of 10,000 CCU represents $100.00 USD in fees, after any discounts and before tax.

Tax is handled by the marketplace that bills you. For Claude Platform on AWS, that is AWS Marketplace. For Claude in Microsoft Foundry, it is the Azure Marketplace.